**`X-RateLimit-Remaining` and `X-RateLimit-Type`**

These are two response headers from the Zoom REST API that report rate-limit status. The REST API common-errors reference in the partner-built Zoom plugin for Claude reads both from a response object and logs them together, with the remaining value first and the type in parentheses.

```javascript
const remaining = response.headers.get('X-RateLimit-Remaining');
const type = response.headers.get('X-RateLimit-Type');

console.log(`Rate limit remaining: ${remaining} (${type})`);
```